**Q: Is there a quick check for whether my prompt to an agentic coding tool is clear enough before I hit enter?**

Ask whether a colleague would understand the request. That test comes from Anthropic's article "How to scale agentic coding across your engineering organization". If a colleague would not follow it, anticipate the questions they would have and provide that information upfront. The article says communicating clearly with AI tools takes practice, and it observes that many developers expect immediate mind-reading and get frustrated when results miss the mark. It lists developing effective prompting habits among the common challenges of an agentic coding rollout.